Sticky notes on a monitor list the ways a brewery's batch-planning agent edits old messages before resending them to Claude Sonnet 5.5. Each edit invalidates the thinking blocks after it under the Claude API's preserved-thinking check, and the developer wants one view of them all.

The "Causes found" table of a preserved-thinking migration report is that view. It has seven required columns and the caption "ranked by reasoning lost":

```
Pattern | Site (file:line) | Traffic class | Deliberate? | Conversations affected | First-break turn | Reasoning lost (turns)
```

Each sticky note becomes a row. The trimming of old fermentation-log tool results gets its pattern, the file and line that does it, its traffic class, whether anyone intended it, how many conversations it touches, where they first break, and the turns of reasoning lost. The costliest cause sits on top.